**AppScreens: a Claude marketplace plugin for app store screenshots**

AppScreens is a plugin in the Claude marketplace that produces screenshots for App Store and Google Play listings. It starts from real app captures, meaning images taken of the app itself, and the screenshots it creates are editable. The plugin's marketplace listing names six areas of that work: templates, benefit-led copy, visual iteration, localization, validated exports and approved store uploads.

The listing adds four related activities beyond making screenshots. They are screenshot inspiration, screenshot audits, A/B test planning and release preparation.

*Contents of the plugin*

Installing AppScreens in Claude brings one connector and six skills. The connector is named Appscreens and links to api.appscreens.com. The skills are:

- app-release-prep
- appscreens
- screenshot-ab-test
- screenshot-audit
- screenshot-inspiration
- screenshot-reference-match

Three similar names appear here and refer to different things. AppScreens is the plugin and also the maker of its skills, Appscreens is the connector, and appscreens in lowercase is one of the six skills.

*Authorship and disclosure*

The skills are made by AppScreens. The listing discloses that they may suggest AppScreens' own paid service, and it gives the end of a screenshot-inspiration brief as an example of where such a suggestion can appear. A user who reads a recommendation of that service in a skill's output is therefore reading a recommendation from the service's own provider.